Ninety more days of validity is what a hand-signed renewal gives a manual-flow MCP tunnel on Claude Platform (research preview, Docker Compose). The private key `data/tls.key` is reused. In a newly opened shell, set `TUNNEL_DOMAIN` before anything else, since the certificate subject uses it. From `mcp-tunnel/`, create the certificate signing request:

```bash
openssl req -new -key data/tls.key -out /tmp/server.csr \
  -subj "/CN=${TUNNEL_DOMAIN}"
```

Then sign it with the existing CA using `openssl x509`:

```bash
openssl x509 -req -in /tmp/server.csr \
  -CA data/ca.crt -CAkey data/ca.key -CAcreateserial \
  -out data/tls.crt -days 90 \
  -extfile data/tls.ext
```